**A retry loop that starts getting 429**

Rafael is tuning his collector's settings and has a shell loop that checks the same telemetry destination every two seconds, hoping to see the moment his fix takes effect. Some of the calls come back with status 429 instead of a test result.

The loop calls the Claude API's beta Test a Telemetry Destination endpoint, `POST /v1/organizations/telemetry_destinations/{destination_id}/test`. Callers should wait 10 seconds between tests of one destination, and a request that arrives sooner may be answered with 429.

Rafael's fix is to lengthen the pause in his loop to 10 seconds. A loop is still how he repeats the check, because each call sends the `anthropic.test` span once and never retries. He stops the loop when `result.type` in the response body is `success`, since an HTTP 200 also accompanies a `failure` result.